**Tracing One Field at a Time: Where a Python Handler Finds Session Details**

A chat bot should post a message when a Claude Managed Agents session stops running, saying why it stopped and how the outcome grader rated the work. The Python SDK handler begins like this, inside a Flask route:

```python
event = client.beta.webhooks.unwrap(
    request.get_data(as_text=True),
    headers=dict(request.headers),
)
data = event.data
if data.type == "session.status_idled":
    session = client.beta.sessions.retrieve(data.session_id)
```

`unwrap()` verifies the signature against the raw body and returns the parsed event. Three pieces of information are then needed.

*Which session?* `data.session_id` is on the webhook. Event type and resource IDs are all that the body offers.

*How did grading go?* The request does not say. Leaving out `outcome_evaluations` is intentional, as is leaving credential secrets out of vault notifications. A handler that wants more than the notification fetches the resource. Timing needs care too: `session.status_idled` may be delivered before `session.outcome_evaluation_ended`, so the bot should handle both types and rebuild its message from freshly fetched state each time, with no assumption about which comes first.

*Why did it stop?* Neither `data` nor `session` has a `stop_reason`. The handler lists the session's events and reads the field from the latest `session.status_idle` event. A value of `budget_reached` changes what the bot should say: further `user.message` events return a 400, and only changing or removing the budget resumes the session.

One limit applies to the trigger itself. With async tools, `session.status_idled` might not fire for a call that is waiting on the application.